A film-production scheduling agent calls a crew-roster server and an equipment-rental server. The producer wants a weekly count of calls per vendor, and the developer has been guessing the vendor from each tool's name.

No guessing is needed in Claude Managed Agents (beta, header `managed-agents-2026-04-01`). The `name` given to a Model Context Protocol (MCP) server in the agent's `mcp_servers` array is surfaced on MCP tool events in the session event stream. Suppose the servers are declared like this:

```json
[
  { "type": "url", "name": "crew-roster", "url": "https://crew.example.com/mcp" },
  { "type": "url", "name": "gear-rental", "url": "https://gear.example.com/mcp" }
]
```

Tool events then carry `crew-roster` or `gear-rental`. Names are unique within an agent, so grouping the events by server name yields the per-vendor count.